# Design note: what an MCP server's name does in Claude Code

When you register a Model Context Protocol (MCP) server with `claude mcp add`, you make up its name. The server at `https://code.claude.com/docs/mcp` can be called `claude-code-docs` or `docs` with no difference in how it works. Claude Code uses the chosen name to label the server's tools in Claude's output and to identify the server in commands such as `claude mcp remove`.

**In prompts.** The name is usually unnecessary in a prompt, because Claude picks relevant tools by itself in a Claude Code session. It becomes useful when another tool, such as web fetch, could answer the same question. A prompt like "Use the claude-code-docs server to look up what MCP_TIMEOUT does" guarantees that the request travels through the named server.

**In output.** A tool call to an MCP server appears labeled with the server's name. To tell whether a reply came from the server or from Claude's built-in knowledge, look for that label. The first call to a server may be preceded by a permission request from Claude Code, which you approve so the call can go ahead.

**In cleanup.** Each connected server consumes some of Claude's context window, since its tool names and server instructions are loaded in every session. Passing the name of an unused server to `claude mcp remove` keeps that space available.